**Our model gateway identifies models by numeric codes like 0042. How do I hook that up to self-hosted Claude Managed Agents?**

Use `inference.gateway.model_map`. Each key is a model ID that agents can name, and each value is the ID that your gateway wants in its place. The map is mandatory under `inference.provider: gateway`. It lives only in the YAML settings file, with no `CMA_` environment variable.

```yaml
inference:
  gateway:
    model_map:
      "<model ID agents name>": "0042"
```

Put quotes around every value, following the same rule as `inference.headers`. Your codes show why: YAML doesn't read a bare `0042` as text, and for `inference.headers` such an unquoted value makes the server refuse to start. On Docker Compose the file is `compose.config.yaml`, and on Kubernetes it is the Helm chart's `server.config` value.